Identity profiles for @Claude, which are named and reusable policy bundles, are bound to scopes. The `config-guide` skill of the `claude-tag-troubleshoot` plugin lists three kinds of scope: the organization, a workspace agent scope, and a channel agent scope. The relationship runs many-to-many. A single profile can be bound to many scopes, and a single scope can have many profiles bound to it.